**Background processes and thread status**

Background processes left behind by a call, in a Claude Managed Agents cloud environment with async tools (beta), don't keep the thread `running`. Such a process can outlive the call's timeout, and it can outlive an interrupt. It can stop when the sandbox gets no calls for a few minutes, even while a script is open.